**A merged policy file as the on switch, and the organization-wide off switch**

Merging a file of approval rules, called a policy file, into a GitHub repository's default branch is enough to activate the feature after its prerequisites are satisfied, so everyone able to make that merge can activate it. Shutting it off across a Claude organization is open to an Owner or a Claude Ship admin, and later policy file merges don't bring it back. The feature controlled this way is Claude Approvals, in public beta for Team and Enterprise plans.